`↓ to resume subagent` is a footer hint that Claude Code offers as of version 2.1.326. It appears in the footer shown after Ctrl+C stops background agents. The hint has a condition: it is offered while a stopped subagent is listed.